**`timeout=None` on a streaming request (Anthropic Python SDK)**

`timeout=None`, passed to `client.with_options()` for a streaming request, removes the limit on how long a started stream may go without data. The Anthropic Python SDK otherwise fails such a stream after 5 minutes by default.

```python
stream = client.with_options(timeout=None).messages.create(
    max_tokens=1024,
    messages=[{"role": "user", "content": "Hello, Claude"}],
    model="claude-opus-5-6",
    stream=True,
)
```

A number in place of `None` sets a different limit. Placement matters here, since a `timeout` given to the client also changes the limit for non-streaming requests.